**Q: How do I know my Anthropic organization for Claude Models on Google Cloud (Anthropic managed) is live, and how do I get into it?**

Watch the button on the Claude page in the Google Cloud console. Once the organization is active, its label becomes **Open Claude Console**.

Clicking it triggers an IAM access check by Google Cloud. Google Cloud then redirects your browser to `platform.claude.com`, where you arrive signed in to the new organization that setup created for your project.

Because Google Cloud IAM decides who gets in, your role matters. Of the three predefined roles for this offering, `roles/claude.admin` on the project is the only one that lets you open the Claude Console.